**Annotated configuration: an identity provider with a private CA on a Docker Compose MCP tunnel**

The files below belong to a Claude Enterprise MCP tunnel on Docker Compose. They let Claude reach a private OAuth authorization server whose certificate comes from a private certificate authority (CA).

```yaml
# config/mcp-proxy.yaml
routes:
  docs: http://docs-mcp.example.corp:8080
  auth: https://sso.example.corp:8443
upstream:
  tls:
    ca_file: /path/in/container/ca-bundle.pem  # placeholder path
```

```yaml
# config/tunnel-client.yaml
servers:
  # existing entries stay here
  - name: auth
```

**`auth` under `routes`.** This line maps the route name to the authorization server. It exposes each path on that host and port to Claude and to any process that can reach the proxy, so an address that serves only the OAuth endpoints is the better target where you have one.

**`- name: auth` under `servers`.** Docker Compose needs the name in this second file too. Make both edits on each host that runs the tunnel stack.

**The resulting URL.** The route name plus the tunnel domain on the tunnel's page in claude.ai gives a tunnel hostname like `https://auth.abc123.tunnel.anthropic.com`. Port `8443` is not part of it. Testing it in a browser proves nothing, because it accepts connections only from Claude.

**`upstream`.** All routes share these settings. If the file already has an `upstream` key, add to it and keep what the other servers need. The nesting here is what the dotted name `upstream.tls.ca_file` means.

**`ca_file`.** The value names a bundle, mounted in the proxy's container, that holds the private CA along with any CA already in it. For a public CA, or one that you added to the proxy's image, set `upstream.tls.include_system_cas` to `true`.

**Not in these files.** The proxy's own server certificate must cover the new hostname before you apply the change. A wildcard certificate, such as the setup component's, does. Any other kind needs renewing with one that also covers it.